**Three places that MCP tunnel images can come from**

A Docker Compose install of a Claude Enterprise MCP tunnel can pull its images from the default location, `us-docker.pkg.dev/anthropic-public-registry/images/`, from a private registry holding a copy of the release, or from a repository of images built for a forward proxy. That last case uses the form `<repository>@<digest>` and requires a registry sign-in on every host. Whichever applies, the choice is recorded in `.env`: the `tunnel-gateway` address goes in `PROXY_IMAGE`, and the `tunnel-client` address goes in `TUNNEL_CLIENT_IMAGE`. The default addresses end in a digest, not a tag.